**Rescuing a login when the browser misbehaves**

Sanjay, a technical writer, tries to connect Claude Code to a hosted tool. On the first attempt no browser window appears. Later he gets through the login page, but the final redirect lands on a connection error, and he is about to start over.

Both problems have a manual route during OAuth sign-in to an MCP (Model Context Protocol) server from the `/mcp` menu in Claude Code.

- **The browser doesn't open automatically.** He copies the URL that Claude Code provides and opens it himself.
- **The redirect fails with a connection error after he authenticates.** He copies the full callback URL from the browser's address bar and pastes it into the URL prompt that appears in Claude Code.

The callback URL is the address the browser was sent to after login, and he pastes all of it.